**Q: While streaming from the Claude Messages API, how do I match the pages found by a web search back to the call that requested them?**

Use `tool_use_id`. The results arrive in a `content_block_start` event whose `content_block` has type `web_search_tool_result`. Its `tool_use_id` equals the `id` of the earlier `server_tool_use` block that made the search, and its `content` is a list of `web_search_result` items with fields such as `title` and `url`:

```sse
event: content_block_start
data: {"type": "content_block_start", "index": 2, "content_block": {"type": "web_search_tool_result", "tool_use_id": "srvtoolu_xyz789", "content": [{"type": "web_search_result", "title": "Quantum Computing Breakthroughs in 2025", "url": "https://example.com"}]}}
```

This result belongs to the search call with id `srvtoolu_xyz789`. After the results block, Claude's response with citations follows in the stream.